**Getting local output into Anthropic's sandbox**

A client-side shell tool prints five measurements from the user's machine, and the next step is to average them with the Claude API code execution tool. The sandbox cannot see the local file or any variable that held those numbers, since nothing carries over between the two environments in either direction. The measurements have to appear in the code execution call's own input. Explicitly including outputs in a subsequent tool call is how results move between environments.